A developer building a Model Context Protocol (MCP) client likes tidy data, so she converts every tool name to lowercase before storing it. A tool published as `getUser` ends up in her table as `getuser`, and her lookups no longer match the published name.

SEP-986, the MCP proposal on tool name format (created 2025-07-16, Final status), states that tool names are case-sensitive. Capitalization is part of the name, which makes `getUser` and `getuser` two different names. The fix is to remove the lowercasing step, store each name exactly as it was published, and compare names with an exact match. A name such as `DATA_EXPORT_v2` keeps its mix of capitals and lowercase in the same way.

SEP-986 is preserved as a historical record of the accepted design; the current MCP specification and its changelog hold the authoritative requirements.